The CONTRIBUTING.md file of the Anthropic SDK for Python, in the GitHub repository anthropics/anthropic-sdk-python, opens by saying where the SDK's documentation lives: platform.claude.com/docs/en/api/sdks/python. The SDK is the library that gives Python applications access to the Claude API. For anyone who wants that documentation changed, CONTRIBUTING.md gives one instruction, which is to open an issue.